Nobody at a used-bookstore pricing service has touched the project's logging settings, and a new hire asks which Claude activity is being recorded anyway.

On Claude Models on Google Cloud (Anthropic managed), which is the Claude API operated by Anthropic behind a Google Cloud project, each API route belongs to one of two Cloud Audit Logs types. Entries appear under the `claude.googleapis.com` service, and the two types start in opposite states:

- **Admin Activity logs** are always on. They cover the encryption key routes, plus some other organization-level routes that the IAM permissions page doesn't list.
- **Data Access logs** stay off until someone enables them. They cover most routes, including messages.

With untouched settings, the bookstore therefore has Admin Activity entries only. Recording its pricing requests requires turning on Data Access logs for `claude.googleapis.com`.